A Free plan user who only wants to look at a protein in three dimensions needs no extra setup in Claude: choosing the `.pdb` or `.cif` file in a chat on a computer is enough. On Team and Enterprise plans this depends on **Artifacts** being on, and some organizations see attached files as text instead. The line is drawn at leaving comments on the structure and converting it, two actions that require a paid plan with Claude Science added.